**Both have "V2" in the name, so I figured Inspector V2 launches on MCP TypeScript SDK V2. Am I wrong?**

They are separate milestones. The Inspector V2 Working Group charter aims for general availability of the new Web, CLI and TUI Inspectors at the end of Q2, while Inspector Core running on MCP TypeScript SDK V2 is targeted for the end of Q3. Inspector Core is the shared-code layer behind all three front-ends, and it consumes the TypeScript SDK. The Q3 milestone carries a condition: it is gated by the TypeScript SDK Working Group's delivery schedule. SDK maintenance is out of scope for the Inspector group, which plans to adopt SDK V2 once it is available.